**Design review: testing feature coverage by sending requests**

A team in an organization with HIPAA readiness enabled on the Claude API proposes a simple check: call each feature once, and treat any feature that doesn't return a `400` error as approved for protected health information (PHI). The review rejects this method for three reasons.

First, success proves nothing about coverage. A HIPAA-enabled organization can receive a `400` that names refused features such as `code_execution`, but the API can't be relied on to block every ineligible feature. The browser use tool shows the gap: it isn't covered under HIPAA readiness, and requests that include it are not blocked. The obligation stays with the organization, which must not send PHI through a feature rated "No" for HIPAA.

Second, the proposal's fallback of reading the zero data retention (ZDR) column confuses two things. Eligibility for ZDR differs from coverage under a Business Associate Agreement (BAA). The web fetch tool is rated "Yes" for ZDR and "No" for HIPAA, and the HIPAA Implementation Guide marks it as not covered. A ZDR arrangement doesn't block such a feature.

Third, the proposal carries Messages API ratings over to Claude Managed Agents. The platform features table lists features related to both, but its values describe the Messages API. In Claude Managed Agents, no feature is eligible for HIPAA readiness. The one exception in that product concerns a different arrangement: self-hosted Managed Agents are eligible under legacy zero data retention (Legacy ZDR).

The approved procedure checks each feature against the signed BAA, the HIPAA Implementation Guide at https://trust.anthropic.com/resources, and the HIPAA column of the feature eligibility tables before any PHI passes through it.